A brand manager at a snack company wants to know how teenagers and young adults talk about her category before a planning meeting, and she would rather ask in a chat than dig through reports. The Cafeteria connector, listed in the Claude marketplace, is built for brand and research teams who have a Cafeteria account and want to ask what young consumers think, straight from Claude. It draws on Cafeteria's Gen Next research, Gen Next being Cafeteria's term for young consumers, and covers brand mentions, demographics and real responses. What she can see is limited to the responses her own organization has access to. If her company holds an account, she adds the connector to Claude and puts her questions there.